**Calling the Google-managed data controls update endpoint from a shell**

The Claude API lets an organization change the encryption key and storage bucket settings that apply to a Google Cloud project used with Claude on Google Cloud's Agent Platform. The call is a POST to `https://api.anthropic.com/v1/organizations/providers/google/projects/$PROJECT_NUMBER/data_controls`, and it is a beta endpoint.

1. Find the project's number, a value like `123456789012`. The project ID is not what the path takes.
2. Pick a credential tied to a user or service account. Either an OAuth access token with the `org:admin` scope or an organization-scoped API key whose owner has a role that can update these controls will do; `admin`, `owner` and `primary_owner` qualify. An Admin API key is refused with `403`.
3. Send the request with three fixed headers and the bearer credential:

```bash
curl https://api.anthropic.com/v1/organizations/providers/google/projects/$PROJECT_NUMBER/data_controls \
    -H 'Content-Type: application/json' \
    -H 'anthropic-version: 2026-10-21' \
    -H 'anthropic-beta: google-managed-data-controls-2026-09-01' \
    -H "Authorization: Bearer $ANTHROPIC_API_KEY" \
    -d '{}'
```

4. Replace the empty `{}` after `-d` with the change you want. That JSON body carries `cmek` (the customer-managed encryption key control), `storage` (the customer-owned storage control), or both. A control you omit is left as it was.

The `Authorization` header is wrapped in double quotes so that the shell expands `$ANTHROPIC_API_KEY`, while the other headers use single quotes because they are literal. Before any of this works, your organization must have proved that it owns the project, and only one organization at a time can have controls on for a given project.